Knowing when a local Zoom recording is ready on Windows can be done by watching a process. The Zoom plugin's Meeting SDK guide explains that once `StopRecording()` has been called, Zoom converts the recording to MP4 with an encoder executable, and that an app may monitor it. The guide checks for the encoder with its own `IsProcessRunning` helper:

```cpp
const std::wstring encoderProcess = L"zTscoder.exe";
if (IsProcessRunning(encoderProcess)) {
    encoderHasStarted = true;
}
```

The encoder being watched is `zTscoder.exe`.